# Review notes: preparing a Claude Code plugin for version 2.1.323

These comments were left on a plugin that ships a mod, a `tool.list` hook and an `agent` setting. They apply the plugin changes that Claude Code 2.1.323 introduced on November 12, 2026.

**1. The wildcard hook on `engine.create` (blocking).** The mod uses a `*` hook to withhold a `$` noun. The release reduced `*`, namespace and negated hooks on `engine.create` to observing. Adding or withholding a `$` noun requires hooking `engine.create` by name. Run the validator after the rewrite:

```bash
claude plugin validate
```

It was changed to fail a mod whose `engine.create` hook is not written in the one accepted form. Mods that are already installed keep loading, so the fact that users can load this one does not show that it passes.

**2. Reach of the `tool.list` hook.** Tools that such a hook adds or removes were made to apply to the model and to every agent. Confirm that no agent depends on the tool this hook removes.

**3. The `agent` setting.** It was deprecated. It still takes effect, but users will see a warning at startup, in `claude plugin list` and in `claude plugin validate`.

**4. Install behavior.** The install command prints progress to stderr. Since 2.1.323, `claude plugin install` and `/plugin` show a warning in place of success when that happens. Also verify the git submodule: marketplace and plugin installs were changed to fail when a submodule is not on the commit its repository records.